Initial setup, later profile adjustments, international expansion planning, handbook changes, offer letter review and leave monitoring each have a matching component in one Claude marketplace plugin. Setup and adjustment belong to the skills `cold-start-interview` and `customize`. Expansion work is split between `expansion-kickoff` and `expansion-update`, while `handbook-updates` and `hiring-review` handle handbook edits and offers. Leave monitoring is done by an agent, `leave-tracker`. The plugin that bundles all seven is Employment Legal.